# How to manage a role with the Zoom Contact Center API

The Roles tag of the Zoom Contact Center API has 10 operations, as recorded in the endpoint inventory of the partner-built Zoom plugin (`anthropics/knowledge-work-plugins`). These steps use all ten. Paths are relative to `https://api.zoom.us/v2`, and the operation ID follows each call. Check the exact scopes for each operation on its Zoom API Hub page first.

1. See which roles exist with `GET /contact_center/roles` (`listRoles`).
2. Add a role in one of two ways. `POST /contact_center/roles` (`createRole`) creates one, and `POST /contact_center/roles/duplicate` (`Duplicatearole`) duplicates one.
3. Read a single role with `GET /contact_center/roles/{roleId}` (`getRole`), and change it by sending PATCH to the same path (`updateRole`).
4. Remove privileges from the role, if needed, with `DELETE /contact_center/roles/{roleId}/privileges` (`Deleteroleprivileges`).
5. Assign the role with `POST /contact_center/roles/{roleId}/users` (`assignRoleUsers`), then list the role's users with GET on that path (`getRoleUsers`).
6. Take the role away from one user with `DELETE /contact_center/roles/{roleId}/users/{userId}` (`deleteRoleUser`).
7. Delete the role itself with `DELETE /contact_center/roles/{roleId}` (`deleteRole`).

Three of these calls use DELETE, and the path determines what each one removes:

```
DELETE /contact_center/roles/{roleId}
DELETE /contact_center/roles/{roleId}/privileges
DELETE /contact_center/roles/{roleId}/users/{userId}
```

The first deletes the role, the second deletes role privileges, and the third unassigns the role from a user.